A window of 200k tokens seems large, yet it is finite, and agents still meet four problems with it: context limits, when a long conversation or complex task outgrows the window; computational cost, since attention scales quadratically and large contexts are expensive to process; repeated patterns, where each similar task needs the same explanation again; and information loss, when important early material disappears as the context fills. The 200k figure was given for the Claude 4 family in "Memory & context management with Claude Sonnet 4.6", the Claude Cookbook notebook of May 22, 2025.